**Q: 3L here. My instinct is that a case cite on a card Claude wrote from memory needs checking before I memorize it. Does the law-student flashcards skill in anthropics/claude-for-legal agree?**

It does, in a warning it calls the citation check. When cards are generated from model knowledge rather than from material you pasted, the rule and any case or statute cited on the back were generated by an AI model and have not been verified. The skill says to confirm such a card before memorizing it, against your outline, your casebook or a research tool such as Westlaw or CourtListener.

Its reason is stated in one line: "A wrong card drilled to mastery is worse than no card."